**Q: On the workspace endpoint of the Claude Rate Limits API, `source.type` says `workspace` on every single value. What's the point of the field if it never varies?**

It varies once you ask for inherited values. `source` tells you where a limit's `value` comes from: `{"type": "workspace"}` marks an override stored on the workspace, and `{"type": "organization"}` marks a value the workspace inherits from the organization. The endpoint's default is to return overrides only, so in that mode `source.type` is always `workspace`. Pass `include_inherited=true` and the inherited values show up as well, at which point `source` is how you tell the two kinds apart.